**One request a day: how Mira asked for more throughput**

Mira runs a translation service on Claude Models on Google Cloud (Anthropic managed). Her organization has no HIPAA readiness, no zero data retention (ZDR) arrangement, and no customer-managed encryption keys (CMEK), so the Claude Console's request form is open to it.

On Monday morning she opened the **Rate limits** page and noticed a **Custom tier** badge. She briefly took it as a sign of special treatment, but every organization on this offering sees that badge, whatever its usage tier. At the top right she clicked **Request higher limits**.

Her draft had a problem. She had pasted daily token totals under **Peak tokens per minute**, where **Input** and **Output** mean the per-minute peak. She replaced them with figures from her busiest minute, then subtracted tokens read from the cache from **Input**. For most models, cache reads don't count toward input-token limits, a rule called cache-aware ITPM.

She had picked two models in **Which models?**, and the numbers she typed would apply to each of them. One model needed less, so she wrote its figures in **What are you building, and why do you need higher limits?**, after describing the service and her reason. That field also takes a request for a higher monthly spend cap, so she added one. In **Expected monthly spend** she rounded $7,480.50 to 7500, since the field wants whole US dollars and rough estimates are fine.

Every field has to be filled, and **Contact email** takes a single address, so she entered her own. She reread the form before clicking **Send request**, because an organization can send only one request every 24 hours. Anthropic Support would review it and reply to that address.